Two separate numbers matter when C# code talks to Claude: the version of the client library and the version of the Claude API. They look different (13.0.0 versus `2026-10-21`), but one decides the other. Whichever API version was current when a major library version shipped is the one that its requests use. To get onto a new API version, an application installs a new major library version. This coupling is how the Anthropic C# SDK, the `Anthropic` package on NuGet, handles API versioning.